**Anthropic Java SDK 0.1.0-alpha.10**

Version 0.1.0-alpha.10 of the Anthropic Java SDK, released on 2025-01-29, added citations on the API side. On the client side it added a `close` method as well as `_queryParams` and `_headers` methods. The release also contained a breaking change: union variant methods and variables received better names, so code using the previous names was affected.